**Questions a Deal Team Might Ask About the Tabular-Review Skill**

These answers concern the tabular-review skill in the corporate-legal plugin of Anthropic's claude-for-legal repository, which reviews a batch of documents into a table.

*What format does the table arrive in?*
Claude is told to ask whether the team works in Excel (`.xlsx`) or Google Sheets. Whichever is chosen, CSV and markdown are always written as fallbacks. The destination is the deal folder, Drive or wherever the user says.

*How does the example M&A diligence schema sort clauses?*
It uses `classify` columns, which return one value from a fixed list of options. Change-of-control clauses are classed as `silent`, `consent_required`, `consent_not_unreasonably_withheld`, `automatic_termination` or `notice_only`. Assignment restrictions are classed as `silent`, `consent_required`, `consent_not_unreasonably_withheld`, `freely_assignable` or `assignable_to_affiliates`.

*What if the contracts don't fit a column's options?*
The sample run, a test on a few documents before the full review, is meant to expose this. A `classify` column whose answers fall outside its options needs more options or a change to `free`, the short free text type. The same run looks for two other signals. Mostly `unclear` answers point to an ambiguous prompt that should be rewritten, and paraphrases in a `verbatim` column call for reinforcing that it must be character-for-character.

*Why are there three "not found" states rather than an empty cell?*
The states `not_present`, `unclear` and `needs_review` are three different pieces of information. The skill's illustration is that a deal team treats "the contract is silent on assignment" very differently from "the assignment clause is ambiguous," and collapsing them into one blank cell would erase the difference.